No specific figures, whether dollars or percentages, belong next to a cost lever if the Claude API profile behind it came from source code alone. Without usage and cost reports, application `usage` logs or a stated bill total, a precise number would make an estimate look like a measurement. Levers can still be ordered against one another, using an order-of-magnitude band or relative buckets: largest, medium and small.